A few dozen evals per topic, such as "growth," is the point beyond which adding more brought diminishing returns, and each new model generation lowers that ceiling. The right count still varies with how complex the business area and its data model are, so it should be tuned by watching whether offline accuracy predicts online accuracy. These findings about sizing eval sets for analytics agents come from Anthropic's data team, in "How Anthropic enables self-service data analytics with Claude," dated June 3, 2026.